**My MCP App's expand button works in the browser but does nothing in a chat that's in its own Claude Desktop window. What changed?**

Claude offers fewer display modes there. The mode that a view (a rendered instance of your app's UI) requests must be in `hostContext.availableDisplayModes`. Claude lists `inline` and `fullscreen` in that field, but only `inline` where views can't leave the conversation, such as a chat in its own Claude Desktop window. Check the list before showing your own button. In this TypeScript, `app` is the MCP Apps SDK `App` instance and `expandButton` is your button:

```ts
const context = app.getHostContext();
const canExpand = context?.availableDisplayModes?.includes("fullscreen") ?? false;
expandButton.hidden = !canExpand;
```